Nothing failed when a furniture-delivery company moved its appointment-email writer from Claude Sonnet 4.5 to Claude Sonnet 5.6, yet replies take longer and use more output tokens. The developer never asked for reasoning, so he suspects a bug.

The behavior is expected. His Messages API request has no `thinking` field (`Thinking` in the C# and Go SDKs), and an absent field means different things on different models. Claude Sonnet 4.6, Claude Sonnet 4.5, Claude Sonnet 4 and Claude Haiku 4.5 run such a request without thinking. Claude Sonnet 5.6 (`claude-sonnet-5-6`) runs it with thinking and returns no error, so nothing in the error log flags the change. Thinking takes time and is billed as output.

Claude Sonnet 5.6 can't turn thinking off. To minimize it, he sets `output_config.effort` to `"low"`, raises `max_tokens`, and handles `thinking` blocks in responses.